**Presenting a plan for approval in the Python Agent SDK**

When Claude shows the user a plan to approve, the plan text goes in an optional `str | None` input called `plan`. The result tells your code several things: which plan was presented (`plan`), whether the caller was a subagent (`isAgent`), where the plan was written if it was saved to a file (`filePath`), and, optionally, whether the Agent tool can be used in this context (`hasTaskTool`). The built-in tool that does this is `ExitPlanMode`.

```python
{
    "plan": str | None  # Optional; the plan to show the user for approval
}
```